**The last-message accessor after a refusal**

The message thread helper's last-message accessor normally gives the finished response of a streamed turn. It exists in four SDKs:

```
C#    thread.LastMessage
Go    thread.LastMessage()
Java  thread.lastMessage()
PHP   $thread->lastMessage()
```

A refusal (`stop_reason: "refusal"`) is the exception. The accessor then still returns the response from the turn before, or nothing if the refused turn was the first. The refusal itself has to be read from the stream's events. This applies to message threads, the Claude API beta (`message-threads-2026-08-12`) that keeps a conversation on the server briefly.